**I like putting my few-shot examples at the very end, after the user's question. Does placement matter once I turn on prompt caching for Claude?**

It does, because Claude prompt caching reuses prefixes, meaning the prompt from its start up to a marked block. The prefix is assembled as a hierarchy: `tools` first, `system` second, `messages` last, and each level builds on the levels before it. Examples that trail a changing question sit behind content that differs on every call, so their prefix differs too. Move everything static to the beginning of the prompt: tool definitions, system instructions, context and examples. Then add `cache_control` to the block where the reusable part ends, for instance the last system block:

```json
"system": [
  { "type": "text", "text": "Instructions..." },
  {
    "type": "text",
    "text": "Examples...",
    "cache_control": { "type": "ephemeral" }
  }
]
```